Whether stdout logging is safe in a C# Model Context Protocol (MCP) server depends on how the server communicates. If it uses standard I/O (STDIO), output on stdout corrupts its JSON-RPC messages, so such logging is banned. If it answers with HTTP responses, standard output logging leaves them untouched. The kind of server for which stdout logging is fine is therefore the HTTP-based one.